**When is uploading a file first better than putting it in the message?**

I'm fairly new to the Anthropic API. I see I can either embed a file as base64 in my request or upload it separately with the Files API. The upload is an extra call, so when is it worth it?

Two situations make the Files API particularly useful. The first is when you reference the same file multiple times: you upload it once, get a file ID, and point to that ID in each message instead of resending the encoded data. The second is when the file is larger and would be cumbersome to include in every request as base64. A big PDF that you plan to ask about repeatedly fits both cases.